**Q: Old tool outputs are clogging my Claude agent's context. Which setting drops them?**

Use the context editing strategy `clear_tool_uses_20250919`, known as tool use clearing. Context editing is the capability of Claude 4 models that manages context automatically during long sessions, and this strategy clears old tool results when the context grows large. Its triggers and retention policies are configurable. It is one of two context editing strategies; the other, `clear_thinking_20251015`, manages extended thinking blocks and requires thinking to be enabled, so for a buildup of tool results `clear_tool_uses_20250919` is the one that fits. The Claude Cookbook notebook "Memory & context management with Claude Sonnet 4.6" covers context editing with a code review assistant that handles long reviews.